**Addressed to this server, still current, never seen**

Every time a self-hosted Claude Managed Agents deployment presents a signed JWT, known as a workload authorization grant, the authorization server asks three questions among its checks. Is the grant meant for this server? Is it still within its lifetime? Is this the first appearance of its identifier? A grant that fails any of them isn't valid. The first answer comes from finding the server's issuer URL in `aud`, the second from an `exp` that hasn't passed, and the third from a new `jti`.